After months of adding skills and agents from different places, a tech lead named Arjun suspects that some of them take up a lot of room in his Claude Code conversations. He started a spreadsheet to guess which items are heaviest and where each one came from.

The `/context` command in Claude Code gives him a visualization for this. Claude Code 2.0.74, released December 19, 2025, improved it in three ways: skills and agents were grouped by source, slash commands were shown, and the display was sorted by token count, tokens being the units in which that room is measured. Arjun types the command in a session:

```
/context
```

The grouping tells him where each skill and agent comes from, and the sorting lets him compare their sizes.